**`response.content` after an adaptive thinking request (TypeScript SDK)**

`response.content` is the array of content blocks that the Claude API returns, and `block.type` tells the code which property to read. A block of type `"thinking"` carries `block.thinking`; a block of type `"text"` carries `block.text`. The request below uses adaptive thinking on Claude Opus 5.6 and opts in to summarized thinking text, which would otherwise be empty.

```typescript
const response = await client.messages.create({
  model: "claude-opus-5-6",
  max_tokens: 16000,
  thinking: { type: "adaptive", display: "summarized" },
  output_config: { effort: "high" },
  messages: [{ role: "user", content: "What is 27 * 453?" }],
});

for (const block of response.content) {
  if (block.type === "thinking") {
    console.log("Thinking:", block.thinking);
  } else if (block.type === "text") {
    console.log("Response:", block.text);
  }
}
```